**What a bypassed `ui/open-link` response means**

A `ui/open-link` request that bypasses Claude's **Open external link** confirmation modal resolves successfully as soon as the open is attempted. The response carries no indication of whether the browser actually opened the tab. An MCP App, the app a directory connector embeds in Claude, should not treat that success as confirmation that the user reached the destination.